Sandboxes in a self-hosted Claude Managed Agents environment on Kubernetes are managed by a component that you look up in that environment's namespace. With several environments, you therefore query each namespace separately, for example when searching logs for sessions whose `/workspace` volumes are at risk in an upgrade from 0.16.0 or earlier. The component is called the dispatcher, and `kubectl` addresses it as `deployment/cma-dispatcher`.